**Tracking IDs in the Zoom Meeting SDK for Web**

The Zoom plugin is a partner-built Claude plugin for planning, building and debugging Zoom integrations, kept in Anthropic's knowledge-work-plugins repository on GitHub. Among its reference files is a short guide titled "Meeting SDK Web - Tracking ID". That guide describes a tracking ID as a means of identifying users across sessions. When people join Zoom meetings from a developer's application, the tracking ID lets that application identify who they are, for analytics and tracking purposes.

Four use cases are named in the guide. Analytics and reporting comes first. User identification across meetings is second, and it is the use closest to the guide's own summary of the feature. The third is integration with the developer's own user database, and the last is conversion tracking.

The guide also says where the value shows up. Tracking IDs appear in meeting participant reports, in dashboard analytics and in webhook payloads. A developer who wants to use the identifier for reporting therefore has three places to look for it, according to the Zoom plugin's guide.

For further reading, the guide points to Zoom's Meeting SDK Web documentation at https://developers.zoom.us/docs/meeting-sdk/web/.